So that an investment thesis can be referenced in later sessions, Claude is told to keep its data in a structured format. A user who manages more than one position should also be offered a thesis review covering the full portfolio. Both directions are written into thesis-tracker, a skill in the equity-research vertical plugin of Anthropic's anthropics/financial-services repository.